For most roles in a Claude Enterprise organization, and for complex multi-step work involving reasoning, research, writing, analysis, or coding, the strong default is Claude Opus, whose token intensity is High. The hardest open-ended jobs, such as deep research, complex analysis, and long-running agentic work, call for Anthropic's most advanced generally available model, at Very High token intensity. That model, meant for the highest-value work, is Claude Fable.